PyTorch's `cu118` and `cu121` wheel indexes are the two install sources that the scvi-tools troubleshooting guide in Anthropic's bio-research plugin offers for fixing a CUDA version mismatch. After checking the system CUDA, the user reinstalls PyTorch from the index that matches it: `cu118` for CUDA 11.8, or `cu121` for CUDA 12.1.

```bash
pip install torch --index-url https://download.pytorch.org/whl/cu118  # For CUDA 11.8
# Or
pip install torch --index-url https://download.pytorch.org/whl/cu121  # For CUDA 12.1
```